**Unflagged statements in Claude for Law School Clinics**

The README for Anthropic's Claude for Law School Clinics plugin advises: "Trust the flags more than the absence of flags." Flags are the inline confidence markers, such as `[UNCERTAIN: ...]`, that the plugin's skills add to output. A statement with no flag means that the skill is confident. It does not mean that the student or attorney may skip verification. According to the README, ABA Formal Opinion 512 requires verification regardless.